Every time a freelance mobile developer opens a pull request, an automated reviewer leaves comments on it. He reads them in a browser tab, flips to his terminal to fix the code, then flips back to mark each comment as handled. He wants to stop bouncing between the two windows.

His reviewer is Greptile, an AI code review agent for GitHub and GitLab, and it has a plugin on the claude.com marketplace. The Greptile plugin lets him view Greptile's automated pull request (PR) review comments and resolve them directly from Claude Code. According to the plugin's listing, this eliminates context-switching between the terminal and the browser. Once his Greptile API key is set up, he can type a prompt such as "show me the Greptile review for PR #42", read the comments where he is already working, and resolve them there.